**Q: I've picked my collaboration for "Now find your own loops." What am I supposed to look at in it?**

That exercise, from "The 4D Framework" lesson in Claude Academy's AI Fluency for Creative Work course, has you examine four things:

1. Where you run the inner loop (describing what you want, evaluating what comes back, refining), and where it breaks down.
2. Where the outer loop operates, meaning the decisions about what gets handed over and what stays yours, plus your responsibilities when the work goes into the world.
3. How the two loops interact in your practice.
4. What the human collaborator did that you had to do yourself.

The fourth item applies only if you compared a human collaboration with an AI one.